An employee who signed up for a non-Enterprise Claude account with a work email address sits beyond the reach of the company's Claude Enterprise controls, and so does all the activity in that account. New sign-ups using the company's domain can also land outside the organization. Both gaps last until the organization completes one irreversible step, which is claiming its domain. That step is among the prerequisites that block group setup.